Researching competitor ads, writing creative briefs, building reports, diagnosing performance and analyzing winning creative are five jobs that an advertiser might bring to Claude. One Claude marketplace listing names all five among its capabilities. It belongs to the GoMarble plugin, which the listing calls GoMarble's paid media agent inside Claude.